Carta Healthcare is a medium-sized healthcare company in North America that uses the Claude Platform, with AWS as its partner. According to Anthropic's case study on the company, it began with a frustration at Stanford Children's Hospital, where slow, manual data collection was holding back progress. Carta's response was to pair AI with clinical expertise so that clinical data abstraction, the extraction of registry answers from hospital records, would be faster, higher in quality and lower in cost. Carta calls this approach "hybrid intelligence."